At a bank's development group, Amara approves commands in Claude Code for VS Code mostly by keyboard. After an upgrade, pressing 2 on a request turns the command down, and the card has fewer choices than she remembers.

Her administrator has set `allowManagedPermissionRulesOnly`, and the cards reflect it. Claude Code 2.1.331 (November 23, 2026) changed VS Code permission cards, the prompts where a user approves or refuses an action, to show only Yes and No when two conditions both hold:

1. `allowManagedPermissionRulesOnly` is set.
2. The card would offer an allow rule.

On those cards, key 2 answers No. Amara should drop the habit of pressing 2 without looking and choose Yes when she wants the command to run. The change was described only for cards that meet both conditions.